`RepResult.model` is an optional string in hillclimb state schema v2, the `state.json` format for the claude-api skill's eval reports. A `RepResult` is the record of one repetition (rep) of an eval case for a variant, and `model` holds the id of the model that produced that particular rep. The value is taken from the response.

```ts
model?: string,   // model id that produced this rep (from the response)
```